**An architecture review asked me to confirm Anthropic SDK middleware's release status per platform. What do I put in the table?**

Enter "stable" in every row. SDK middleware, the hook that runs your code before the HTTP client sends a request and after it receives the response, has stable status on seven platforms:

- Claude API
- Claude Platform on AWS
- Amazon Bedrock
- Amazon Bedrock (bedrock-runtime)
- Microsoft Foundry
- Claude Models on Google Cloud (Anthropic managed)
- Claude Models on Google Cloud (Google managed)

Some of these names look alike but are separate entries. Amazon Bedrock and Amazon Bedrock (bedrock-runtime) are each stable, and so are both the Anthropic-managed and the Google-managed variants of Claude Models on Google Cloud.